A subtitle-timing fixer will let an agent rewrite files with shell commands, and its developer has been comparing folder timestamps on her laptop to work out whether those commands touch her own system. Self-hosted Claude Managed Agents gives her a quicker check. In its Docker Compose stack, which is meant for development and not production, workers run each session in a sandbox container of its own, and the container's name begins with `cma-sandbox-`.

With the session's ID in `SESSION_ID`, she connects through the `ant` CLI:

```bash
ant beta:sessions connect "$SESSION_ID"
```

In the chat view, she sends:

```text
Run `hostname` with the bash tool and tell me the output.
```

A reply that starts with `cma-sandbox-` names the container that executed the command. That answer shows her that the bash tool ran in a sandbox and not on her machine. The container still lives on her Docker host, so the machine should hold nothing she needs to protect.